**Q: I'm the security reviewer for a planned database restore of self-hosted Claude Managed Agents. Apart from lost data, what should I flag?**

Flag two side effects. First, a restore lifts agent pauses that were set after the backup, and pauses that came from risk detection are lifted too. Have the team follow the "Keep a pause through a database restore" procedure, which sends them back to the regular restore steps. Skipping it is appropriate only when they're sure that no agent was paused and no sandbox was force-stopped since the backup.

Second, ask whether the deployment uses workload authorization grants. A restore can remove the credentials of those grants, so a team that uses them should read the rollback rules for grants before doing anything else.